Monitoring the limit is one of the guardrails that keep a non-promptable Claude offering's limits working. Such an offering relies on limits that the product enforces, and monitoring has two parts. The developer watches for replies that go past the limit. The developer also acts on people who repeatedly try to get around it, either by throttling them or by blocking them.